Billing is one reason to fix a buffering model gateway in self-hosted Claude Managed Agents: a single failed turn can involve several attempts, and each one might be billed. This happens with streaming on, when the gateway holds a reply for too long and the server keeps retrying until the turn fails. "Too long" means more than 5 minutes by default, a threshold set by `limits.stream_idle_timeout`.